Running one Zoom Virtual Agent campaign across a website and a native mobile app draws on four plugin skills in sequence. Work begins with virtual-agent and continues with virtual-agent/web. Next comes a mobile skill, either virtual-agent/android or virtual-agent/ios, and contact-center closes the sequence. This ordering is the skill chain given for the "Virtual Agent Campaign Web and Mobile Wrapper" use case in the Zoom plugin, a partner-built Claude plugin in anthropics/knowledge-work-plugins.